Fetch is the page-reading tool in TinyFish, a Claude marketplace plugin that provides a cloud browser and web agent. It reads a web page and extracts clean, token-efficient content, and it handles pages rendered with JavaScript as well. With it, Claude can read, summarize, or scrape up to 10 URLs at once.